**Q: Our media team is sizing up the D&B Digital Audiences plugin for Claude. I assumed it covers a few thousand segments, all from Dun & Bradstreet alone. Correct?**

No, on both counts. The Claude marketplace listing for D&B Digital Audiences states that marketers and media teams can discover and explore over 80,000 audience segments, which is far more than a few thousand. That figure also spans more than one company's data: the listing counts segments across Dun & Bradstreet and its data partners together. The number is Dun & Bradstreet's own claim in its listing, and it is given as "over 80,000" rather than as an exact total.